HashiCorp Vault does not have to mount its login methods at `kubernetes` or `approle`, but those are the paths that a self-hosted Claude Managed Agents server assumes under `secret_store.type: hashicorp_vault`. A different location goes in `secret_store.kubernetes.mount_path` or `secret_store.approle.mount_path`, whichever matches the method in use. Kubernetes login has a further requirement: bind the Vault role that the server logs in as to the server's service account. The server shows that account's token at each login, reading it from `/var/run/secrets/kubernetes.io/serviceaccount/token` unless `secret_store.kubernetes.service_account_token_file` gives another path.